**Q: When a Claude Haiku 4.5 stream errors out, my code clears its buffer and then thinks about retrying. A colleague says that's backwards. Why?**

Your colleague is right, because that buffer is what recovery depends on. For Claude 4.5 models and earlier, step one after a Messages API stream is interrupted is to capture the partial response: every piece of content that reached you successfully before the error. The continuation request is built from it. In Python, you can collect the text as it arrives:

```python
client = anthropic.Anthropic()
received = []

with client.messages.stream(
    model="claude-haiku-4-5-20251001",
    max_tokens=1024,
    messages=[{"role": "user", "content": "Hello"}],
) as stream:
    for text in stream.text_stream:
        received.append(text)
```

Partial tool use and thinking blocks cannot be recovered, so resumption starts from the latest text block. Clearing the buffer is correct for streams with structured outputs or strict tools, where you discard the partial output and resend the request.